The last-run checkpoint is the signed log commitment that your verifier stored at the end of its previous pass over the Access Transparency transparency log (beta, Compliance API). Together with the origin string you derive from your organization UUID, it is what API responses must verify against before you trust them. Its tree size becomes the starting point of the consistency proof that each later run requests. The checkpoint endpoint supplies the latest checkpoint only on the first run, when no stored one exists yet.